Customer-owned storage in Enterprise Frontier Safeguards (EFS, in beta) keeps a workspace's encrypted prompts and responses in a bucket in your own cloud account. Switching it on is not instant. For a new workspace, or a workspace that has no bucket yet, the change usually lands within 10 minutes, though it can take longer. After the first new object shows up in the bucket, allow another 10 minutes. Schedule your checks and your move to production around both waits.